`EnableQuery()` and `StartMeetingQuery()` are the two calls that the Zoom plugin's Windows AI Companion example (anthropics/knowledge-work-plugins) uses to bring up AI Query, Zoom's AI Q&A about meeting content. The first belongs to `IMeetingEnableQueryHandler`, the second to `IMeetingStartQueryHandler`. Each call is guarded: it runs only when the handler is non-null and `IsForRequest()` returns false.

```cpp
void onQueryStateSupportedButDisabled(
    IMeetingEnableQueryHandler* pHandler) override 
{
    if (pHandler && !pHandler->IsForRequest()) {
        pHandler->EnableQuery();
    }
}

void onQueryStateEnabledButNotStarted(
    IMeetingStartQueryHandler* pHandler) override 
{
    if (pHandler && !pHandler->IsForRequest()) {
        pHandler->StartMeetingQuery();
    }
}
```